**Q: What does a SKILL.md file look like inside?**

SKILL.md is the instruction file in an Agent Skill, a folder that gives Claude a reusable capability. The example on Anthropic's Agent Skills page begins with a header block between `---` lines:

```
---
name: internal-comms
description: A set of resources to help me write all kinds of internal communications, using the formats that my company likes to use. Claude should use this skill whenever asked to write some sort of internal communications (status reports, leadership updates, 3P updates, company newsletters, FAQs, incident reports, project updates, etc.).
license: Complete terms in LICENSE.txt
---
```

The header has three fields: `name`, `description` and `license`. The `description` says both what the skill is and when Claude should use it. After the header come three Markdown sections, titled "When to use this skill", "How to use this skill" and "Keywords".